**Half my pages are sideways. Worth fixing?**

*I inherited an archive with landscape pages turned 90 degrees, some faint text, decorative typefaces and a few enormous files. What should I clean up before it goes to the Claude API?*

Rotate those pages to their proper upright orientation. The other preparation steps for the best PDF results match the rest of your list: make sure the text is clear and legible, use standard fonts, and split large PDFs into chunks when needed.

Splitting deserves attention for the enormous files. A request allows 600 pages (100 when its context window is under 1M tokens), but dense PDFs can fill the context window sooner, and requests with large PDFs can fail before the page limit even with the Files API.